Chess-opening statistics at a coaching platform come from Python code, so the team rebuilt one container with Python and pushed it under the tag `latest`. Their checklist for the switch is incomplete.

The team uses the `cma-sandboxes` Helm chart for Claude Managed Agents (beta), which gives each session its own pod on Kubernetes. Adding tools such as Python or Git involves both of the chart's images:

1. Build both from the repository at the release's tag. The install guide in `anthropics/anthropic-cli` on GitHub has the commands.
2. Push them to your registry under the names `cma-dispatcher` and `cma-sandbox`.
3. Tag them with the chart's version, for example `0.1.2` when installing with `--version 0.1.2`.
4. Set `image.registry` to your registry.

If you pin image digests, replace them with the digests of your own images.